**Caching for custom skills**

Caching, in the Claude Cookbook's list of performance optimizations for custom skills, means reusing skill containers. Custom skills are the specialized expertise packages that you create to teach Claude your organization's workflows. The impact the Cookbook assigns to this strategy is faster responses. The other strategies on that list target different goals: minimal frontmatter speeds up discovery, lazy loading cuts token usage and composition avoids duplication.